One product manual, hundreds of customer questions: only the manual repeats between Claude API calls, so only the manual should be cached. Split the user message's `content` into separate text blocks, put the manual first, and attach the prompt caching marker to that block alone.

```json
"messages": [{"role": "user", "content": [
  {"type": "text", "text": "<product manual>", "cache_control": {"type": "ephemeral"}},
  {"type": "text", "text": "<customer question>"}
]}]
```

The question block in this JSON is deliberately left without `cache_control`, because it changes on each request. This layout is the shared-prefix, varying-suffix pattern.